**An approval refused for an organization that is already linked**

Consider two teams that share one Claude organization, where the developer has made a separate user profile (customer record) for each. The first team approves the Linked billing app, a beta Claude API feature for billing customers' organizations, and its profile is linked. The second team then selects the same organization for its own profile. Within one app an organization links to only one profile, so this second approval is refused with `user_profile_already_linked`.